# Design note: a role detail panel built on Get RBAC Role

**Goal.** Our internal admin tool needs a panel that shows one RBAC (role-based access control) Role. The data comes from the Claude API's Get RBAC Role endpoint, `GET /v1/organizations/rbac_roles/{rbac_role_id}`. The RBAC Roles API serves Claude Enterprise organizations only, so the panel is meant for those organizations alone.

**Success path.** An HTTP 200 response carries an `RBACRole` object. The endpoint's example response includes `id`, `display_name`, `type`, `source`, `created_at` and `updated_at`. The panel uses `display_name` as its heading, prints `id` beneath it, and lists the remaining fields as rows.

**Dates.** In the example, `created_at` and `updated_at` arrive as strings shaped like `2024-10-30T23:58:27.427722Z`, not as numbers. Our parser has to accept the six-digit fractional seconds and the trailing `Z` before the panel formats the values for display.

**Failure path.** The tool branches on `error.details.error_code` in the response body, since that is where the endpoint places its specific codes. Branching on the HTTP status alone was rejected, because status 400 covers two separate codes, `parent_organization_required` and `organization_type_not_supported`. The panel shows whichever of them was returned, spelled exactly, so that an administrator can tell them apart. The third code, `rbac_role_not_found`, comes with status 404 and gets its own message.

**Fallback.** The general HTTP errors of the Claude API can also come back from this endpoint. Any failure that matches none of the three codes goes to a default branch, which displays the HTTP status and the response body.